**Quick one: how do I test whether a browser can do screen share with Zoom's web Video SDK?**

Call `ZoomVideo.checkSystemRequirements()`. In the Zoom Video SDK for Web, this static method checks browser compatibility and returns a `MediaCompatibility` object made of three booleans. The Zoom plugin for Claude documents the shape as follows:

```typescript
interface MediaCompatibility {
  audio: boolean;   // Audio support
  video: boolean;   // Video support
  screen: boolean;  // Screen share support
}
```

The `screen` field is the one you want for screen sharing, while `audio` and `video` report support for audio and video in the same result.

```typescript
const { audio, video, screen } = ZoomVideo.checkSystemRequirements();
```